**Q: I run a second plugin that also paints behind the Claude Code window. Surely clearing a theme in Theme examples only removes that plugin's own scene and leaves the other one alone?**

Not on newer versions of Claude Code. A session has one theme at a time, so on those versions clearing a theme with Anthropic's Theme examples plugin clears whichever theme stands, even one set by another plugin. A second side effect appears when another backdrop mod, meaning a plugin that paints behind the chat, is installed: a fireworks show or a theme preview from Theme examples ends on a bare window. It stays bare until the other mod sets its backdrop again.